The action-creator skill in the email-agent demo of Anthropic's claude-agent-sdk-demos repository ships three example template files. An action template is a TypeScript file that defines an email operation the user runs with one click in chat. `templates/send-payment-reminder.ts` sends invoice reminders to a specific vendor. `templates/forward-bug-report.ts` forwards bugs to engineering with AI analysis. `templates/archive-old-newsletters.ts` archives newsletters from specific sources. The skill points to these files as references for common patterns.